**Specification for a shared error handler across SDK languages**

A platform group maintains services in Go, Java and Rust that register Amazon S3 buckets for customer-owned storage, a part of Enterprise Frontier Safeguards (EFS), which is in beta. Each registration goes through the Admin API and creates an External Storage, meaning Anthropic's record of the bucket. This specification says how every service handles a refusal.

**Getting the error code.** The Go and Java services read the error's text, which holds the full response body, and extract `error.details.error_code`. The same approach would serve Python, TypeScript, C#, PHP and Ruby. The Rust service can't use it, because the body is absent from a Rust error's text. It calls `error_code()` on the API error. Its build also depends on the Admin API methods being enabled through `cargo add anthropic --features admin`.

**Acting on the refusal.**

| What the refusal shows | Meaning | Handler's action |
|---|---|---|
| `organization_not_eligible` | Customer-owned storage isn't available to the organization | Stop and report the code |
| A message to contact the Anthropic account team | The organization may send these requests, but Anthropic hasn't approved it for customer-owned storage | Stop and forward the message to a person |
| The bucket is already registered | Anthropic won't register one bucket twice | Look up the existing record |
| Anything else | The three cases above aren't exhaustive | Log the code and stop |

**Looking up a duplicate.** The handler sends `GET /v1/organizations/external_storage`, which lists the organization's External Storage records, and finds the earlier registration of the bucket there.